The Creative Value Lens and the Production Lens are partner tools in Claude Academy's AI Fluency for Creative Work course. The Creative Value Lens, also called the Value Lens, describes what a creative work is for. The Production Lens describes what that work costs to make. The course teaches the Value Lens first and introduces the Production Lens in the lesson that follows.